A consultancy's operations manager wants to see which client engagement each developer's Claude Code usage belongs to. For now, developers jot it down in a shared sheet at the end of the week.

Claude Code can label usage through settings. `attributionProject` names the claude.ai Project that a person's usage is reported under. It can go in any settings file, so a developer may place it in a client repository's `.claude/settings.json`, in `.claude/settings.local.json`, or in the user file `~/.claude/settings.json`, and the firm may include it in managed settings.

For a firm-wide default, there is `attributionProjectPolicy`, which sets the organization's default Project for usage reports. That key is managed-only: it goes in the settings the organization deploys and nowhere else.